A logistics coordinator opens her laptop and finds new activity in chat, email, shared documents and the team's task board. She wants one overview instead of checking each tool in turn.

The digest skill in the Enterprise Search plugin handles this. The plugin lives in Anthropic's GitHub repository anthropics/knowledge-work-plugins, and the skill is defined in `enterprise-search/skills/digest/SKILL.md`. It directs Claude to scan recent activity across all connected sources and generate a structured digest, daily or weekly, that highlights what matters.

Enterprise Search is primarily designed for Cowork, Anthropic's agentic desktop application, and it also works in Claude Code. Since the skill reads from every source the coordinator has connected, she receives a single organized summary of recent activity.